A Safety Case response file is what your team creates under `review-responses/` in a customer-owned bucket to answer a case in Enterprise Frontier Safeguards (EFS, in beta). Its timing matters when a workspace's storage is about to change. If the workspace's bucket is swapped for another or removed while cases are open, Anthropic might not read the file. Answer all of the workspace's open Safety Cases, let each one close, and change or remove the bucket after that.